**All our users connect to a vendor's MCP server with one shared key in `headers`. Anything I should check before rolling out the update?**

Yes. From version 20.3155.0, Claude Desktop on 3P runs read-only tools with no policy entry on recognized servers without a prompt in the Claude tab. When a `managedMcpServers` entry's `headers` carry a key that users share, Claude can read anything that key lets those tools read, and the user isn't asked.

Act before devices update if you want a prompt. For one tool or one server, set the tool or `"*"` to `"ask"` in the entry's `toolPolicy`, which also applies in Auto mode. For all servers, set `mcpPersistentAlwaysAllowEnabled` to `false`, which doesn't prompt in Auto mode or bypass permissions mode.